**Lab exercise: decide whether a session is safe to delete (Python SDK, self-hosted Claude Managed Agents)**

**Task.** A nightly job removes finished sessions from a self-hosted Claude Managed Agents server. Deleting a session deletes its outputs, the files that the agent wrote under `/mnt/session/outputs`. Write the step that runs first: it saves the outputs and reports anything doubtful. The Files API and its file events are in preview on self-hosted servers, and the events may change.

**Solution.** `client` is an `Anthropic()` client pointed at your server.

```python
import time

betas = ["managed-agents-2026-04-01", "self-hosted-files-2026-12-09"]
event_types: list = ["user.tool_result", "session.files_synced"]

synced = False
for _ in range(60):
    latest = client.beta.sessions.events.list(
        session_id, types=event_types, order="desc", limit=1, betas=betas
    )
    if latest.data and latest.data[0].type == "session.files_synced":
        synced = True
        break
    time.sleep(5)

errors = client.beta.sessions.events.list(
    session_id, types=["session.error"], betas=betas
)

saved = []
for file in client.beta.files.list(scope_id=session_id, betas=betas):
    if file.downloadable:
        with client.beta.files.with_streaming_response.download(
            file.id, betas=betas
        ) as content:
            content.stream_to_file(file.id)
        saved.append((file.filename, file.id))

print(synced, errors.data, saved)
```

**Discussion.** The first loop polls every 5 seconds for up to 5 minutes, stopping once the newest matching event is `session.files_synced` and no longer the last tool result. The SDK defines no type for that event, and the event never arrives for a turn that changed no outputs.

The second call matters even after a successful wait, because `session.error` events report outputs that the server couldn't store.

The download loop skips the client's own uploads, which are listed but not downloadable, and writes each output under its ID because names can repeat.

If `synced` is still `False`, copying might be unfinished. Compare `saved` with the files that you expect before allowing the deletion.